**Q: Newbie here. How would my Claude help bot "know" which three articles out of thousands matter for a given question? Do I hand-pick them?**

You don't need to choose them by hand. An embedding model, such as one from Voyage AI by MongoDB, converts your information into vector representations. Those vectors allow dynamic retrieval: the information relevant to the customer's current query is pulled in, rather than all possible context going into every prompt sent to Claude. The pattern is called Retrieval Augmented Generation (RAG), and it makes a Claude support chatbot more scalable and responsive.

Keep one limit in mind. Embedding-based RAG is not sufficient for questions that need real-time information, such as account balances or policy details. Those call for tool use instead.